**Code review: Python client migration to Claude Models on Google Cloud (Anthropic managed)**

A pull request moves a Python service from Claude Models on Google Cloud (Google managed) to Claude Models on Google Cloud (Anthropic managed). The original code created a client with the global endpoint:

```python
from anthropic import AnthropicVertex

project_id = "MY_PROJECT_ID"
region = "global"

client = AnthropicVertex(project_id=project_id, region=region)
```

The proposed replacement:

```python
from anthropic import AnthropicGoogleCloud

client = AnthropicGoogleCloud()
```

**Comment 1, client: approved.** The empty constructor is correct. `AnthropicGoogleCloud` takes the project and workspace ID from environment variables, so neither is passed in code. Please confirm that the deployment sets both, and that the SDK package providing this client is installed.

**Comment 2, Messages API calls: no rewrite needed.** With the SDK, these calls stay as they are, except for model IDs and features. Check feature support for each feature the service uses.

**Comment 3, model ID: change requested.** The service still names `claude-haiku-4-5@20251001`. For models earlier than Claude 4.6, the `@` ahead of the snapshot date turns into a hyphen, so the ID should read `claude-haiku-4-5-20251001`.

**Comment 4, smoke-test script: change requested.** The repository also has a cURL request that was left untouched. Unlike an SDK call, it needs three changes: the URL, the headers, and the body.

**Comment 5, access.** The identity that runs this service needs `roles/claude.user`. Run a test request to verify the setup before running the service itself.